**`InputRequiredResult` in MCP tool calls**

`InputRequiredResult` is a response that a Model Context Protocol (MCP) server MAY give to `tools/call` when additional input is needed before the call can complete. It follows the multi round-trip requests mechanism of version 2026-07-28. This example asks for a GitHub username through a form:

```json
{
  "jsonrpc": "2.0",
  "id": 2,
  "result": {
    "resultType": "input_required",
    "inputRequests": {
      "github_login": {
        "method": "elicitation/create",
        "params": {
          "mode": "form",
          "message": "Please provide your GitHub username",
          "requestedSchema": {
            "type": "object",
            "properties": {
              "name": { "type": "string" }
            },
            "required": ["name"]
          }
        }
      }
    },
    "requestState": "eyJsb2NhdGlvbiI6Ik5ldyBZb3JrIn0..."
  }
}
```